Managing Zoom user roles involves eight APIs, which create, update, delete, assign and unassign roles, list roles and their members, and get role information. Two classic OAuth scopes list all eight. For sub account user roles the matching scope is `role:master`; the one described as covering all user roles is `role:write:admin`. Both entries appear in the classic scopes file of the oauth skill in the Zoom plugin for Claude (anthropics/knowledge-work-plugins).